Someone following a Claude Tag thread in Slack might see Claude report a hardcoded secret in its changes right after a push, or fix an injection risk after committing. Such findings come from a review of the changes in the session's repository, which runs on a commit, on a push, and at the end of each reply Claude finishes. Claude handles what the review finds or describes it in the thread, while the commit or push itself proceeds. The review is the work of Anthropic's **Security Guidance** plugin, which has to be added before it runs.